Mei works in a frontend repository and brings a sibling folder of shared tooling into her Claude Code session with `--add-dir`. That folder's settings list an extra plugin marketplace and enable some plugins, yet after an update none of them take effect. She has only ever accepted the trust dialog for the frontend repository.

Claude Code 2.1.319 changed what a directory added with `--add-dir` may contribute. It supplies `extraKnownMarketplaces` only once that directory's own trust dialog has been accepted. In interactive sessions, the same condition applies to its `enabledPlugins`.

Trust is counted for the added directory itself, so accepting the dialog for the frontend repository was not enough. Once the shared tooling folder's own trust dialog has been accepted, its `extraKnownMarketplaces` and `enabledPlugins` contribute to Mei's interactive session.